**Is the credential ID enough to archive a vault credential?**

*I assumed that because each credential has its own unique ID, I could archive it with just that. Do I really need to track which vault it lives in?*

Yes, you need both. The Claude API's beta Archive a Credential endpoint takes two path parameters, and each is a string. `vault_id` identifies the vault that contains the credential, while `credential_id` is the unique identifier of the credential you want to archive. They appear in the URL in that order:

```
POST /v1/vaults/{vault_id}/credentials/{credential_id}/archive
```

The credential object that this endpoint returns carries both values, as `id` and `vault_id`. In Anthropic's example response they are `vcrd_011CZkZEMt8gZan2iYPQfSkw` and `vlt_011CZkZDLs7fYzm1hXNPeRjv`.